**Worked example: attendance figures for one Zoom meeting**

The usage-reporting guide in the partner-built Zoom plugin (in Anthropic's knowledge-work-plugins repository on GitHub) derives attendance figures from a meeting's participant report. That report comes from `GET https://api.zoom.us/v2/report/meetings/{meetingId}/participants`. The `meetingId` may be either the meeting ID or the meeting UUID, and a UUID that contains `/` or `//` has to be double-encoded:

```javascript
const encodedId = meetingId.includes('/') 
  ? encodeURIComponent(encodeURIComponent(meetingId))
  : meetingId;
```

Suppose, as a hypothetical, that the report returns three entries with different emails. The first runs from 10:00 to 10:30, the second from 10:05 to 10:20 and the third from 10:25 to 10:45.

Unique participants are counted with a Set keyed on `user_email`, using `name` when there is no email, so the count here is 3. Each attendance time is `leave_time` minus `join_time`, converted to minutes, which gives 30, 15 and 20.

Peak concurrent attendance is the largest number of people present at once. The guide finds it by turning each join into a +1 event and each leave into a -1 event, sorting them by time and keeping the highest running total:

```javascript
function calculatePeakConcurrent(participants) {
  const events = [];
  participants.forEach(p => {
    events.push({ time: new Date(p.join_time), delta: 1 });
    events.push({ time: new Date(p.leave_time), delta: -1 });
  });
  
  events.sort((a, b) => a.time - b.time);
  
  let current = 0;
  let peak = 0;
  events.forEach(e => {
    current += e.delta;
    peak = Math.max(peak, current);
  });
  
  return peak;
}
```

For the three entries the running total goes 1, 2, 1, 2, 1, 0, so the peak is 2 even though three people attended.